Priya runs a small design studio on a Claude Team plan. Her designers keep asking why they can't hand clients a plain web address for the mockups they build with Claude. The setting she needs is External sharing, an organization setting on Claude Team and Enterprise plans that lets users share artifacts with anyone who has the link. As an Owner, she goes to Organization settings > Artifacts and turns on External sharing.

She should know what happens if she later reverses it. Turning External sharing off does more than block new links: public links that are already out stop working until the setting is turned back on. The exception is any artifact that was individually allowed for external sharing, whose link keeps working.